After rolling out a policy to every staff laptop, a university research lab's sysadmin is surprised. A postdoc who works on the lab's compute server through the Claude desktop app over SSH can still connect that session to Remote Control.

The policy set the Claude Code key `disableRemoteControl` to `true`, which turns Remote Control off, but it was deployed only to employees' computers. In a Desktop SSH session, Claude Code runs on the remote machine and reads that machine's settings, so the laptop's value doesn't stop the connection.

Covering those sessions means the remote machine's settings need the key as well:

```json
{
  "disableRemoteControl": true
}
```

The key is allowed in any Claude Code settings file, including managed settings. Where it applies, Claude Code refuses `claude remote-control`, the `--remote-control` flag, auto-start, and the in-session toggle.